**Q: My breakout's config and mock data are done. What should its README say, and is there anywhere I have to list it?**

In anthropics/agent-sdk-workshop, the hands-on workshop materials for the Python Claude Agent SDK, the README of a new breakout covers three things: the scenario, test prompts, and "what to tinker with". A breakout is an exercise in which attendees assemble pre-built tools and sub-agents into an agent without writing code, choosing from lists and writing prompts instead.

Listing it is the final step: once the README is written, add your breakout to the table in `02-breakouts/README.md`. Check too that you've designed the edge case, a scenario where the obvious move is wrong, since that step comes between filling in `config.py` and writing the README.